A freelance frontend developer has inherited the code behind a client's interactive claude.ai artifact, built with Anthropic's web-artifacts-builder skill, and needs to know which tools she will be working with before she quotes a price. A skill is a folder of instructions and scripts that Claude loads for a specialized task, and this one names its stack explicitly: React 18, TypeScript, Vite, Parcel, Tailwind CSS and shadcn/ui. Two of those handle the build at different points. The project is set up as React plus TypeScript via Vite, while Parcel is the bundler used when the app is packed into one HTML file. Styling comes from Tailwind CSS, with the shadcn/ui theming system and components on top. If she already works with those six technologies, the web-artifacts-builder project holds nothing foreign at the stack level.